"Free, apparently," jokes a developer on a genealogy site, looking at a cost column full of zeros after testing a Claude-powered tool that summarizes old census records. The calls clearly ran, since each row contains a summary.

A zero in a column that should never be zero points to a bug in the runner, the script that sends each eval input through the app and records the results. It should not be reported as a finding. Three causes are typical, and they make a good checklist:

1. A field-name mismatch, where the runner reads a different key than the one that holds the value.
2. A silent lookup failure, where a lookup finds nothing and gives no error.
3. A default value that papered over an exception.

The developer traces how `cost_usd` is filled in, checks each of the three, and withholds the number until the runner is fixed.